Some of a museum app's Claude API calls answer visitors standing in front of an exhibit. Others rewrite catalog descriptions for the archive, and nobody reads those results until days later. The developer pays the same way for both and wonders how much the unhurried work could save.

Batch processing suits the archive job. Its savings ceiling is 50% of the spend on standard-tier traffic that no one is waiting on. If the catalog rewrites cost $600 a month at standard tier, the ceiling is $300. Visitor questions are excluded, because batch adds latency and a person is waiting for each answer. Traffic that already runs as batch is not standard-tier, so it is excluded too. Before quoting the number, the developer confirms the discount on Anthropic's Pricing page and checks that the target platform supports batch, since first-party availability does not automatically carry to Bedrock, Vertex or Foundry.